**Q: If I stay on Opus and just turn effort down, do I lose accuracy?**

On the insurance-claims eval in the Claude Cookbook notebook "Cost Optimization on the Claude API" (August 9, 2026), accuracy held. With prompt caching on, the notebook's Opus model passed 10 of 10 claims in both trials at each effort level, while cost per task fell:

- High: $0.1498 and $0.1512
- Medium: $0.1367 and $0.1370
- Low: $0.1206 and $0.1205

Effort is a request setting. In the Python SDK you pass it to `client.messages.create`:

```python
output_config={"effort": "medium"}
```

This was a saved run on ten claims, and the same notebook saw its Sonnet model miss claims at low effort, so check the result against your own eval.